**We pay Anthropic by invoice. Should my launch schedule for our Linked billing app include time for review?**

*I've blocked out a review phase in the project plan because I was told every published app waits for approval.*

That phase doesn't apply to you. When Anthropic invoices an organization for its API usage, that organization's Linked billing app skips the review.

The advice you heard describes the standard route for Linked billing, the Claude Platform OAuth beta feature that lets customers link their organizations to your app. On that route, the developer proves the app's domain, publishes the app, and Anthropic reviews it, with the Claude Console showing **In review** in the meantime. The exemption depends on Anthropic invoicing your organization for API usage, so confirm that this is your arrangement.